# Troubleshooting: an approve call returns an error

**Applies to:** the Claude API's beta endpoint for approving a member's request for a higher spend limit, `POST /v1/organizations/spend_limit_increase_requests/{spend_limit_increase_request_id}/approve`.

**Symptom:** The call returns an error status instead of HTTP 200.

**Find the specific code.** The HTTP status is only part of the answer. Codes that belong to this endpoint sit three levels deep in the response body, at `error.details.error_code`. With the body saved to `response.json`, this command prints the code:

```bash
jq -r '.error.details.error_code' response.json
```

**Compare it with the known code.** Approve Spend Limit Increase Request has a single error code of its own:

| `error.details.error_code` | HTTP status |
|---|---|
| `sandbox_egress_restricted` | 403 |

When the status is 403, read the field before concluding that this code is the one returned.

**If the code does not match.** The table is not the full set of possible failures. Every Claude API method, this one included, can also return the general HTTP errors, so a failure without `sandbox_egress_restricted` should be handled as one of those.

**Check the headers against a standard call.** A standard curl call to the endpoint sends three headers:

```bash
-H 'Content-Type: application/json'
-H 'anthropic-version: 2026-10-21'
-H "Authorization: Bearer $ANTHROPIC_API_KEY"
```

Authentication uses the `Authorization: Bearer` form. That header is wrapped in double quotes so that the shell expands `$ANTHROPIC_API_KEY`; single quotes would send the variable name literally. The `anthropic-version` header is optional for this endpoint.